Extract refresh tasks get three dedicated tools in one Claude marketplace connector, covering listing, deleting and updating. The listing tool is named `list-extract-refresh-tasks`, the deletion tool is `delete-extract-refresh-task`, and the update tool has the longer name `update-cloud-extract-refresh-task`. The connector that includes them is the Tableau plugin for Claude, made by Tableau.